Every model used through a gateway needs a place in `model_map`. On a self-hosted Claude Managed Agents server with `inference.provider` set to `gateway`, model calls go to a model gateway that you run, and each model must be added to this setting. A model newer than the server's release gets no special treatment: add it to `model_map` exactly as you did the older ones, then restart your servers.